The `k12-check-for-understanding` skill from Anthropic pauses at Step 3 for confirmation. Claude is told to state the selected learning component (one separable idea within the standard) in one plain sentence in a teacher's words, naming any constraint it carries, then give one line of rationale and ask one direct question. It does not proceed to Step 4 until the teacher answers. If the teacher redirects to a different component or to more than one, that choice becomes the scope anchor, restated with its rationale in one line, and every item is scoped to it.